A newsroom editor ends each Claude workshop by telling reporters to "be critical," and nobody knows what to do with that advice. He wants concrete questions for people who use Claude's Chat.

Anthropic's curriculum supplies Discernment checks, questions for evaluating what Claude gives back, one for each durability level (how long a feature's effect lasts).

At the Basic level, which includes iteration and file uploads, reporters ask whether the response is actually usable or needs another turn. At the Middle level, which includes thinking and effort, they read the thinking and judge whether the reasoning holds or Claude just sounded confident. At the Lasting level, which includes Projects, they ask whether the Project is feeding Claude the right context or just more context.

The editor can close each workshop with the check matching the level it covered.